**Which version honors a user's Blocked setting for widgets**

On one device with Claude Desktop on 3P, an interactive widget (MCP App) from a local MCP server that the user added is denied a tool that the user switched off or marked **Blocked**. On another device, in a Code session running locally or in WSL, the same kind of call goes through with no prompt. The app version explains the difference. The refusal belongs to releases before Claude Desktop 19.28495.1, and later releases let the call run unless the organization's settings restrict the tool.